A database restore in self-hosted Claude Managed Agents rewinds environment keys, the keys that workers authenticate with, to the set that existed in the backup. This has two effects. Keys that you revoked after the backup become usable again, so you must revoke each of them once more. Keys that you created after the backup no longer exist, so your own workers that relied on one need a new key. The `cma-server-admin` commands `list-keys`, `revoke-key`, and `mint-key` handle these corrections.